New ad campaigns that begin paused cannot go live until the user acts, and this is the control that one Claude marketplace plugin describes for the campaigns it builds. Setting the strategy and approving each move are the user's roles. The plugin making this statement in its listing is the Adspirer Ads & Performance Marketing Agent.